**Q: "Realistic eval" gets thrown around a lot. Concretely, what do I check for an application on the Claude API?**

Check two separate things. One is the case distribution: take a handful of eval cases and compare them with production traffic to see whether they resemble what users really send. The other is the interaction shape, meaning how the exchange is structured. A single-turn eval won't capture effects that appear only in long multi-turn or agentic settings, and the reverse holds too, so a long agentic eval can miss what shows up in single exchanges. An eval may pass one check and fail the other, for example with authentic user questions that are tested one at a time while the product holds long conversations.